A Claude Tag identity token, the signed JWT used in Federated agent access, is checked on five points by whichever system accepts it:

- **Signature**, against the public keys Anthropic publishes, and **issuer**, which together prove Anthropic issued the token.
- **Audience**, which proves the token was issued for the destination it's presented to.
- **Expiry**, which proves the token is fresh.
- **Subject**, which names your organization.